**Q: We're on HubSpot, Gmail and Slack. Those are all example connectors for Anthropic's knowledge-work-plugins sales plugin, right?**

Yes, all three are listed as examples, each in a different category. The CRM examples are HubSpot, Close and Salesforce, and a CRM connector enables opportunities, accounts, contacts and record updates.

For email and calendar, the examples are Gmail, Google Calendar, Calendly and Microsoft 365. That category enables customer threads, drafts, meetings and booking. The chat examples are Slack and Microsoft Teams, which supply team context and let summaries be posted to channels.